**Only two of the three MCP tunnel artifacts passed my cosign check. Can I go ahead and deploy to our Claude Enterprise cluster anyway?**

No. A Claude Enterprise MCP tunnel release has three signed artifacts: the Helm chart, the `tunnel-gateway` image (the proxy), and the `tunnel-client` image. All three must pass cosign's signature and provenance verification. With fewer than three verified, don't deploy the release; look for the fix in the "Verification fails" guidance for MCP tunnels.

Once all three pass, deploy by those same digests, so that the artifacts you run are the ones that you checked. If your cluster pulls from a private registry, copy the verified release to that registry.